**Q: Session's already running in Claude Managed Agents and I need to change the agent's tool setup. Do I have to wait for a new session?**

No. Claude Managed Agents lets you update the configuration tied to a session that is still active. Two kinds of configuration are covered: the agent's MCP server configuration and its tool configuration.

This capability was added on May 19, 2026. If you learned the product before then and assumed that MCP server and tool settings could not change once a session was active, that assumption no longer holds, and you can make the update on the session you already have running.